**Annotated snippet: the last call of an account closure in Python**

An end customer of a product built on Claude Platform has closed their account. Their user profile, the record whose `uprof_` ID was sent on their inference requests, isn't attached to any workspace, so the Python SDK can delete it directly.

```python
client = anthropic.Anthropic()

# profile_id is no longer sent on this customer's requests
deleted = client.user_profiles.delete(profile_id)

print(deleted.id)
```

**The comment records a precondition.** For a departing customer, the application first stops sending the ID and deletes second. A customer who stays after an erasure request follows another sequence: create a new profile, switch their requests to its ID, then delete the old profile. If they are offered zero data retention (ZDR), the rules on replacing a user profile need checking beforehand.

**The call is permanent.** It maps to `DELETE /v1/user_profiles/{id}` and has no undo. The response echoes the ID and carries `"type": "user_profile_deleted"`.

**Its reach is limited.** The details the developer supplied, including `name`, `external_user_details`, and `metadata`, are removed. Anthropic's trust and safety records about that ID are kept, and workspaces remain along with stored data such as files and message batch results.

**Failure handling belongs around it.** After a server error, send the delete again. A `404` on that second attempt counts as success, because user profile endpoints answer `404` for a deleted ID.

**A stray request may still work briefly.** Inference requests with the deleted ID can succeed for up to about 10 minutes. Past that point, platforms that check the ID on every request answer `400`. No platform should keep receiving the ID.